**How often a reminded executor calls the advisor at once**

Ninety-eight percent of reminded attempts on Claude Haiku 4.5, and 74 percent on Sonnet, went straight to an advisor call in Anthropic's tests. In each case the model was the executor, doing the task with access to a stronger advisor model through Claude Platform's advisor tool (beta), and the reminder arrived at turn 2. These figures describe the technique called the mid-conversation nudge.